**The `caller` field on computer tool-use blocks**

`caller` is an optional field of type `BetaToolUseCaller` on the computer toolset's tool-use blocks in the Claude API's beta Messages reference, including `BetaComputerLeftClickToolUseBlock` and `BetaComputerMouseMoveToolUseBlock`. A tool-use block is the object that represents one tool call. The field identifies which party invoked that call, and the reference describes two possibilities: "the model directly, or a server tool on its behalf." Because the field is optional, a block may come without it.

```
caller: optional BetaToolUseCaller
```